The site structure of the Claude for Manufacturing config profile, a shared top-level block plus a `### Site:` block of overrides for each plant, exists to prevent a single failure: "one plant's shift boundary silently applied to another." The profile instructs skills to look up a site-scoped value in the site block first and to fall back to the shared value only afterwards. For a run that spans more than one site, the instruction is to ask which site, not to resolve to the default.